**Three ways that other features interact with server-side fallback**

Few requests to the Claude Messages API use a single feature. Server-side fallback, the beta feature that reruns a refused request on a second model when the request sets `fallbacks`, meets its neighbors in three ways, and each calls for a different response from the developer.

*Some combinations are forbidden.* A request with `fallbacks` can't also use batch processing, a fallback credit token, or the client-side fallback middleware. The developer has to choose one side before sending.

*Some combinations are allowed but reduce the chance of a retry.* With structured outputs or strict tool use, both of which hold the response to a schema, a refusal can arrive with no further attempt. On a message thread, the API might skip a fallback model, and the SDK's beta tool runner uses a thread by default. With Resumable Messages, no fallback runs on a request that resumes after `max_tokens` or after the server timeout. Code in all these cases must still handle `stop_reason` set to `refusal`.

*Some combinations change what the answer looks like.* Effort level, thinking type and fast mode carry no guarantee across models: a fallback model that lacks the requested setting applies its own default and reports no error. Resumable Messages belongs here too, because the fallback model starts the interrupted text again instead of continuing from the break.

The second and third groups surface only in the response. A `fallback_message` entry in `usage.iterations` shows that a fallback model ran, and `model` names the one that answered.